**Q: I'm new here and don't know half of our team's settings. If I skip a question while Claude is customizing a plugin, I assume it fills in a sensible default?**

It is told not to. Under the cowork-plugin-customizer skill in Anthropic's knowledge-work-plugins repository, when you don't know an answer or skip a question, Claude leaves the value unchanged. In generic setup, the mode used for a template plugin that still contains `~~`-prefixed placeholders, the placeholder stays in place. If you skip the question about your team's channel, for example, `~~your-org-channel` remains in the file instead of becoming something like `#engineering`. The skill also tells Claude not to assume that "industry standard" defaults are correct.